Marisol maintains a payroll script for a small bakery chain. Before Claude Code, Anthropic's agentic coding tool for the terminal, touches the tax logic, she wants it to lay out its intended steps. She remembers having to approve a prompt just to get into that planning stage, and the red text that appeared whenever she stopped Claude partway looked like an error.

Claude Code 2.1.0 changed both. It removed the permission prompt for entering plan mode, so users can enter plan mode without approval. The release also added a shortcut that enables plan mode directly from the prompt:

```
/plan
```

In the same version, the "Interrupted" message changed color from red to grey for a less alarming appearance. On 2.1.0, Marisol enters plan mode with no approval step, and stopping Claude produces a grey notice.